Priya organizes online workshops and wants a helper that records each Zoom session and posts reminders in the chat. Her colleague only wants a feed of what participants type. They ask whether one kind of bot does both.

The Zoom plugin's Meeting SDK Bot (Linux) guide lists what each of two bot types can do. A Meeting SDK bot, which joins as a visible participant, gets raw audio, video and share via the SDK. It has full recording control (local, cloud and raw) and can send chat and reactions, which covers Priya's recording and reminders.

An RTMS bot, an invisible read-only service, receives audio, video, text, share and chat via WebSocket. It has no recording control and cannot interact with the meeting. That media list includes the chat her colleague wants, but an RTMS bot could not post Priya's reminders.